Threads Insights - Automations.app, a Claude marketplace plugin for Threads analytics, includes six skills:

- `threads-account-audit`
- `threads-api-readiness`
- `threads-audience-demographics`
- `threads-content-experiments`
- `threads-conversation-quality`
- `threads-discovery-sources`

Each name begins with `threads-`, and the rest of the name points to the area that the skill handles. Automations.app makes the plugin, which has the Verified developer tier.